**Quick scope question: when a platform offers ZDR on Claude to an end customer, what falls outside it?**

The user profiles do. Zero data retention (ZDR) is something your company can offer to eligible business customers, called end customers, on the models that your terms with Anthropic cover. It determines the data retention for their requests: eligible end customers get ZDR, and everyone else gets standard retention. The user profile that you create for an end customer, whose ID you send on requests, isn't covered by ZDR. Anthropic documents separately what a user profile contains and how it uses one, so read that to learn how the profile is handled. Having a profile also doesn't make an end customer eligible for ZDR.